Tom manages a small print shop and once had an assistant forward him "the gist" of a paper supplier's bill. The note left out the attached invoice, and he had to dig for the original before he could enter anything.

The inbox-manager skill in Anthropic's Small Business plugin avoids that problem when it passes an email to another skill. It tells Claude to hand over the whole thread, not a summary. The receiving skill needs four things:

- the attachment
- the sender's address
- the full history
- the timestamps

The skill's stated reason uses bills as the case: a summary loses the invoice PDF, which is the only part that `ap-processor`, the plugin's bill-handling skill, actually needs. Tom's supplier bill therefore reaches `ap-processor` as the complete thread with its PDF attached.